`OutputConfig.Effort` in the Claude Java SDK has five values: `LOW`, `MEDIUM`, `HIGH`, `XHIGH` and `MAX`. Used together with adaptive thinking, the mode recommended for Claude 4.6+ models in which Claude decides when and how much to think, the effort value gives control over the balance between cost and quality.

```java
.thinking(ThinkingConfigAdaptive.builder().build())
.outputConfig(OutputConfig.builder()
    .effort(OutputConfig.Effort.MEDIUM)  // or LOW, HIGH, XHIGH, MAX
    .build())
```